**Q: Under the egress rule, my Claude Code self-hosted runner dies with the error below. Looks like DNS, so I'll open DNS or set `HTTPS_PROXY`, right?**

```
RegisterRunner failed: getaddrinfo EAI_AGAIN api.anthropic.com
```

Do neither: leave DNS closed and `HTTPS_PROXY` unset. The error means the runner is registering directly with Anthropic instead of through the self-hosted Agent Proxy. Check in this order:

1. Confirm that the runner gets the proxy's address.
2. Look for an older `claude`, including one that a wrapper script starts. Update every copy of the proxy first, then the runner's Claude Code.
3. Last, check for settings that make it register directly, such as `--no-agent-proxy-session-tokens`, `SELF_HOSTED_RUNNER_NO_AGENT_PROXY_SESSION_TOKENS`, or `SELF_HOSTED_RUNNER_SKIP_AGENT_PROXY_CHECK`.